A freelancer has built a recipe-editing agent with her own short instructions passed as plain text. Now she wants those instructions rebuilt on each request, and a bare string gives her nowhere to say so.

`SystemPromptCustom` in the Python Agent SDK is the object form of a custom system prompt. It is equivalent to a string `system_prompt` but can also set `snapshot`, where `False` rebuilds the prompt on every request instead of reusing the one the session recorded first. The required fields are `type`, set to `"custom"`, and `prompt`.

```python
from claude_agent_sdk import ClaudeAgentOptions

options = ClaudeAgentOptions(
    system_prompt={
        "type": "custom",
        "prompt": "You edit recipes for clarity.",
        "snapshot": False,
    },
)
```

This form needs `claude-agent-sdk` v0.2.153 or later. The `prompt` text reaches the Claude Code CLI as a command-line argument, so operating system command-line length limits apply.